**Questions and answers: glycans, motifs and format in binder-gauntlet**

These answers concern the binder-gauntlet skill for designed protein binders, found in Anthropic's anthropics/life-sciences repository.

*Why does the skill look for glycosylation on the target?* A binder designed against a bare, truncated crystal construct may target a surface that is covered by glycans or absent on the cell. Check A9 reads the target's UniProt entry for N-glycosylation sequons, glycosites, disulfides, natural variants and isoform boundaries near the binder's footprint. It also re-predicts leads against the full extracellular region or full domain architecture and examines the approach direction relative to the membrane and other domains.

*Does it look for sequons in the binder too?* Yes. N-X-S/T sequons are among the chemical liabilities in item B1, together with free Cys, N-terminal Gln, Asp-Pro, exposed Met or Trp (oxidation), the isomerisation motifs DG and DS, and deamidation motifs ranked NG ≫ NS > NT/NN. Each is reported with solvent exposure and interface membership.

*What about proteases?* Item B5 lists canonical trypsin, chymotrypsin and Asp-N sites that fall in loops with high solvent-accessible surface area (SASA).

*How do these features affect production?* Item B8 infers E. coli as the expression host for a design that is Cys-free and has no glycosylation. It also checks for Trp or Tyr, which make A280 measurable, and for GC%, repeats and homopolymers in a codon-optimised gene.

*Where does a tag go?* B8 looks for the terminus that is solvent-exposed and ≥ 15–20 Å from the interface, which suits a tag, Fc or albumin binder.

*Can the skill predict half-life?* Only in outline. Format (Fc, albumin binding, PEG/polypeptide fusion) sets half-life, not sequence, and an unmodified protein < 30–50 kDa is renally filtered, giving a half-life of minutes to hours. Nothing further is reported as "predicted PK".